**Q: What's `model_context_window_exceeded`? My switch statement, written back when we used Claude Sonnet 4, has no case for it.**

It's a stop reason, one of the values that tell you why a response ended. Claude Sonnet 5.6 returns `model_context_window_exceeded` when its response fills up the context window and stops at that limit.

Code migrating from Claude Sonnet 4 needs this value added wherever it handles stop reasons, so give it a case in your switch statement. While you're editing that code, note that Claude Sonnet 5.6 has one more value to cover if you use structured outputs or strict tool use: `schema_enforcement_failed`, which a response that doesn't match your schema can carry. Amazon Bedrock returns an error in that situation instead.